**My eval says which Claude model is accurate and cheapest. Does that cover speed too?**

No. An eval that scores accuracy and cost per completed task (the run's total cost divided by the tasks a model got right) doesn't measure latency. Claude's models differ in speed as well as in capability and cost, and neither the score nor the cost figure tells you how long a response takes.

Whether you need the extra measurement depends on your product. If your users wait for the answers, time each model's responses on your own cases, just as you scored them for accuracy. Use the same cases and the same prompt for every model, so that the model is the only thing that changes from one run to the next.